A design note for an internal assistant reads: "Tools should be found and loaded when a request calls for them." The assistant runs on the Claude API, and the engineer reading the note has to match the requirement to a feature. The note contains two needs, discovery of tools and loading them on demand. Claude Platform covers both with a single feature, the tool search tool, so that is the one the engineer picks.